A backend engineer at a utility company copied the hand-written Python loop from the Claude Cookbook's zoom tool notebook into a nightly job that reads schematics. In review, a colleague asks what stops a run if Claude keeps requesting closer looks.

Only the model does. The function, `ask_with_zoom_tool_manual`, is built on `while True` and runs until the model stops. It behaves like the notebook's `tool_runner` version in the common path, with two deliberate differences: the runner version bounds iterations at 20 and pause-turn re-entries (resumptions of a turn the server paused) at 5, and the manual version has neither limit. For production use, the engineer should add a cap, for instance by counting iterations:

```python
for _ in range(20):  # instead of: while True
    response = client.messages.create(
        model=model, max_tokens=8192, tools=[ZOOM_TOOL], messages=messages
    )
```

`ZOOM_TOOL` is the definition of the crop-and-magnify tool.